**One command needs a site that the rest do not**

Piotr, a research programmer, runs Claude Code with the sandbox turned on. A single download step must reach a dataset host, and he would rather not open that host for the whole session.

Auto mode handles this case. It is the permission mode in which a classifier model reviews actions instead of the user. With the sandbox on, Claude can name the hosts that a sandboxed command needs on the command itself. The classifier reviews those hosts together with the command, and an approved list opens them for that one command alone. Piotr's download gets the dataset host, and later commands gain nothing from that approval.

Two settings shut this route. If either `strictAllowlist` or `allowManagedDomainsOnly` is on, Claude Code refuses the command's host list, so Piotr checks both settings when a host request is turned down.